The `anthropic_beta_external_storage` resource of the Anthropic Terraform provider, which describes a bucket in an organization's own cloud account that receives inference data from Anthropic, has two preconditions. It needs an organization-level credential. It also depends on Anthropic having enabled External Storage for the organization; where that has not happened, the API returns a 404.